A team lead moving from a public sample target to her group's own targets asks two things: what builds up on the cluster's storage, and how much of it the model sees. The Binder Gauntlet cluster guide, in Anthropic's anthropics/life-sciences repository, says the work volume holds the target files, every candidate sequence and model, and the scores. When the targets are the user's own, the guide treats these as confidential material. It advises placing the namespace and its storage where such material may live and removing the volume when the campaign is archived. As for the model, only what the Claude Code session reads goes to it: job status, log tails, and the tables and files it opens. The bulk stays on the volume, or on the shared filesystem under Slurm.